# Scenario: a workspace whose transcripts and safety data share one bucket

A platform engineer has one remaining workspace on Enterprise Frontier Safeguards (EFS, in beta) that uses a customer-owned Google Cloud bucket. Both of the workspace's storage fields, `safeguards_storage` and `transcripts_storage`, name that bucket.

On Monday she finds an open Safety Case. She has her team respond and postpones the detach until the case closes, since Anthropic might not read a response file once the bucket has been changed or removed.

The case is closed by Thursday, and she runs this Admin API call with the Python SDK. It includes `transcripts_storage` because that field names the bucket too:

```python
client = anthropic.Anthropic()

workspace = client.beta.organization.workspaces.update(
    "wrkspc_01AbCdEfGhJkLmNpQrStUvWx",
    inference_data_privacy={
        "safeguards_storage": {"type": "internal"},
        "transcripts_storage": {"type": "internal"},
        "human_review": {"type": "enabled"},
    },
    betas=["efs-2026-10-01"],
)
```

She enables `human_review` in the same call, as a detach that leaves Anthropic Human Review off can be refused. Putting `safeguards_storage` on `internal` takes the workspace out of EFS. Its new Sealed Safety Data goes to Anthropic-managed storage once the change takes effect, unless the workspace returns to Legacy Zero Data Retention (ZDR).

This was the last detach, so the bucket's status turns to `draining`. She treats the status as unreliable, because it can show early and has no end date. Her actual check is to send test requests with no sensitive data from each workspace that used the bucket and to run `gcloud storage ls` on `slab/` with `--recursive --long` until new objects stop arriving.